Two colleagues at a game studio tried to install the same terminal coding assistant on Windows, and both failed with different messages. Aiko saw `The token '&&' is not a valid statement separator`. Ben saw `'irm' is not recognized as an internal or external command`. Each had pasted the other shell's command.

The Claude Code native install on Windows has one command for PowerShell and another for CMD. Aiko's `&&` error means she is in PowerShell, so she needs the PowerShell command:

```powershell
irm https://claude.ai/install.ps1 | iex
```

Ben's `irm` error means he is in CMD, so he needs the CMD command:

```batch
curl -fsSL https://claude.ai/install.cmd -o install.cmd && install.cmd && del install.cmd
```

To avoid the mix-up, they can read the prompt first: PowerShell shows `PS C:\`, and CMD shows `C:\` without the `PS`.